The Enterprise Admin Console connection is the provider or gateway on the **Connection** page of a Claude Desktop third-party (3P) organization. While a Claude Code terminal uses it, model requests and their content travel from the developer's terminal to that provider or gateway, or to the provider's base URL if one is set. If the administrator set an OpenTelemetry collector, the terminal sends it telemetry too, including the content that the administrator selected. Claude Code continues to contact Anthropic for the sign-in, for the console settings, and for a few other things, such as its own telemetry.